**Code grader and model grader**

The code grader and the model grader are the two graders that score generated code in the Claude Academy course "Claude with Google Cloud's Vertex AI". The code grader handles two criteria: Format (only the requested code type, with no explanations) and Valid Syntax (the code parses as the intended language). The model grader handles the third criterion, Task Following, meaning that the response directly addresses the request and is accurate. Used together, the two provide a comprehensive evaluation.